# Worked example: assigning a cost code through the Claude Admin API

A finance team on Claude Enterprise wants its own system to put the value `CC-1042` on a classic project under the tag `cost_code`. A tag is a reporting category, and a value is the code stored in it. The Admin API sets tags and the Analytics API reports spend. Both are in beta, so paths and names may change.

**Step 1: get a key.** The Primary Owner creates it in Organization settings > Organization > API, with the `read:project_tags` and `write:project_tags` scopes. The team also turns on the Analytics API and adds `read:analytics` to the key, because step 3 needs it.

**Step 2: confirm the tag exists.** The Admin API can list tags, add values to a tag's list and set a project's tags. Creating tags, archiving values and creating projects are beyond it, so an Owner creates `cost_code` in Claude first.

**Step 3: find the project ID.** The ID in a classic project's URL is not the one to use. The API expects the `claude_proj_` ID, which this call lists:

```
GET /v1/organizations/analytics/apps/chat/projects?date=YYYY-MM-DD
```

The date must be at least one day old, and only projects with chat activity on that date are returned. The team therefore picks a day when the project was in use. A project on the new version of projects (beta) is different, since its `chan_` ID comes straight from the URL.

**Step 4: set the tag.**

```
POST /v1/organizations/apps/projects/claude_proj_.../tags
anthropic-version: 2026-10-21
anthropic-beta: ce-project-tags-2026-10-09

{"tags": {"cost_code": "CC-1042"}}
```

The body maps the tag name, exactly as the Owner entered it, to one value.